**Q: I believed the only evidence of a Claude request's geography was the value I sent in it. Does the API report anything back?**

It does. The Messages API response carries a `usage` object, and alongside the token counts that object has an `inference_geo` field showing where inference ran:

```json
{
  "usage": {
    "input_tokens": 25,
    "output_tokens": 150,
    "inference_geo": "us"
  }
}
```

With the Anthropic Python SDK, where `response` is the result of `client.messages.create(...)`, you read it as an attribute:

```python
print(f"Inference geo: {response.usage.inference_geo}")
```

The field shares its name with the request parameter, but in the response it is nested under `usage`. It describes model inference only. Storage at rest and endpoint processing are governed by a separate setting, workspace geo.